The compiler rejects `message.MyField` in a Go app that writes product descriptions for a furniture shop. The developer knows the Claude API reply carries a property named `my_field` (a stand-in name here), but the response struct has no such member.

The Anthropic Go SDK keeps properties that its struct doesn't define in `ExtraFields`, found under the response's `JSON` field. `ExtraFields` has the type `map[string]respjson.Field`, so the lookup key is the property's name, and calling `Raw()` on the entry returns its raw JSON as a string.

```go
message, err := client.Messages.New(context.TODO(), anthropic.MessageNewParams{
	MaxTokens: 1024,
	Messages: []anthropic.MessageParam{
		anthropic.NewUserMessage(anthropic.NewTextBlock("Describe an oak bookshelf.")),
	},
	Model: anthropic.ModelClaudeOpus5_6,
})
if err != nil {
	panic(err)
}
fmt.Println(message.JSON.ExtraFields["my_field"].Raw())
```

This route is for properties outside the struct. A defined property has its own entry, read as in `message.JSON.ID.Raw()`.